**Troubleshooting: the Claude Tag API says Claude is off, but Claude is on in the channel**

*Applies to:* the Claude Tag API (beta, Claude Enterprise organizations only) with a Slack Enterprise Grid.

**Symptom.** You read a channel with inherited values using the Python SDK, and `settings.enabled` comes back false. People in the channel still report that Claude is active.

```python
client = anthropic.Anthropic()

channel = client.beta.organization.claude_tag.slack_channels.retrieve(
    "slch_011CZkZmRt4vNq8sHbYw2KdX",
    include_inherited=True,
)

print(channel.settings.enabled)
```

**First check.** Find out whether the channel is shared across workspaces in your Enterprise Grid. Shared channels are a known gap in audits through this API, and sharing affects the result in three ways.

1. *Another workspace turned Claude on.* Claude can be on because it is enabled for that same channel under a different workspace. A false value read under one workspace is therefore not proof that Claude is off. Look at the channel under the other workspaces that share it.
2. *Slack defaults may be the only settings in use.* Slack defaults are your organization-wide values, set in claude.ai. In a channel shared across Grid workspaces, Claude might apply those alone, regardless of the values in the API response. Compare the behavior you see against the defaults as well.
3. *Access may have changed.* A Claude Tag Bundle is a named set of access such as connectors and repositories. Sharing a channel with another workspace alters which Bundles apply in it, so include sharing in any review of the channel's access.

**If a Grid workspace seems to be missing.** List Slack Workspaces omits Grid workspaces that aren't set up. Look for them in claude.ai.